**Zero data retention (ZDR) and Claude Managed Agents**

Zero data retention (ZDR) eligibility does not extend to Claude Managed Agents, which is in beta. One exception exists: self-hosted Managed Agents under Legacy ZDR. A Managed Agents session is a stateful resource, and the transcript of that session persists until you delete it. Removing a transcript is therefore an action that you take yourself.